Omar does his development on a remote Linux box that he reaches over SSH. He needs to authenticate a Model Context Protocol (MCP) server in Claude Code there, but a sign-in that opens a browser is no use on a machine he only sees through a terminal.

The `--no-browser` flag on `claude mcp login <name>` is meant for this case. That Claude Code command runs a configured MCP server's OAuth flow, and with the flag it prints the authorization URL instead of launching a browser:

```bash
claude mcp login sentry --no-browser
```

For an HTTP or SSE server, Omar completes the authorization at the printed URL and then pastes the redirect URL back at the prompt in his SSH session. The paste-back step is for those two server types; a claude.ai connector has a separate procedure for authorizing again from the shell.